**We only want Claude pulling Gong data in a couple of sales channels. Can I save the Claude Tag connector first and restrict it afterward?**

Sort out the scope first. In Claude Tag, the first credential you add for a service such as Gong from the **Claude's connectors** tab is on in every workspace and every channel as soon as you save it. Clicking **Connect** is what saves it, so at that moment Claude can reach Gong call summaries and deal context across all of them. To give the Gong connector narrower reach, work out where the new connector applies before you click **Connect**.